**Q: A colleague told me that workbooks made with the xlsx-author skill are supposed to include a tab that shows whether the model ties out. Is that correct?**

Your colleague is right. Under its "Balance checks" convention, the xlsx-author skill tells Claude to include a Checks tab. That tab ties the model out and surfaces the results as TRUE/FALSE. The skill gives two examples of what to tie: that the balance sheet (BS) balances, and that cash flow (CF) ties to cash. It follows them with "etc.," so the list is not limited to those two checks. The skill is part of the earnings-reviewer plugin in Anthropic's financial-services repository, and this convention is among those that mirror the `audit-xls` skill.